`transcripts_storage_required` is an HTTP 400 error of the Claude API's beta Create Workspace endpoint (`POST /v1/organizations/workspaces`). It is returned when the Workspace would have `inference_data_privacy.human_review` disabled and `inference_data_privacy.transcripts_storage`, the destination for transcript copies, not set to External Storage. With human review disabled, the organization reviews its own flagged requests, and for this Workspace that storage is the only place it can receive them. The `inference_data_privacy` field requires `efs-2026-10-01` in the `anthropic-beta` header.